If a project depends on Anthropic's ready-made handling of PowerPoint, Excel, Word or PDF files, the choice of product matters. Those four document packages can be used on claude.ai and through the Claude API, but Claude Code does not offer them. Packages you author yourself face no such gap, since all three products accept them. The first group is called pre-built Agent Skills, and the second is called custom Skills.